A startup founder wants a rough idea of how big a full test run of her support agent will be before she starts it. She has only tried a couple of conversations. The support-desk as-tool example run in Anthropic's single-agent-loop-kit, dated 2026-10-09, estimated its baseline from a small trial called a probe. The person ran the probe before the session, at commit 0610370, on tasks t08 and t09 with one rep each. The estimate came from:

```
estimate.py probe --tasks 17 --reps 2 --heavy 2
```

Seventeen tasks at two reps make 34 conversations. The heavy count was 2, for t09 and t12, the two tasks that give a serial number. The plan attached a caution to the result: the estimate rested on only two measured tasks.